**I've taught seventh and eighth grade for years, so I'm picky about annotation and class talk. What does the `k12-lesson-plan-creation` skill call for in those parts of a grades 6–8 ELA lesson?**

For Close Reading, Anthropic's skill has students annotate with an assigned analytical lens, such as claim development, craft moves, or evidence for the central idea. They then compare annotations with a partner. Structured Discussion begins with Think-Write-Pair-Share and opens into a whole-class discussion that moves from literal comprehension to analysis. A fishbowl or Socratic Seminar is the format for grade 8 or for strong groups. The debrief covers the quality of the discussion itself, not just its content.